**Do wildcards in Claude Code's Bash permission rules only work at the end of a command? I want one rule that matches git commands ending in `main`.**

They can go anywhere in the rule. Claude Code 2.1.0 (January 7, 2026) added wildcard pattern matching for Bash tool permissions using `*` at any position. The release gave three examples:

```
Bash(npm *)
Bash(* install)
Bash(git * main)
```

The first places the wildcard at the end, the second at the start, and the third in the middle. That third rule, `Bash(git * main)`, is the shape you are after: `git` is fixed at the front, `main` is fixed at the end, and the `*` stands between them.